Docker Compose deployments of self-hosted Claude Managed Agents shouldn't rely on the host's cloud role for a Files API bucket. Code in a session could take that role and use it to reach every file. The operator gives the bucket its own credential and passes that credential to the server. The bucket here is the file store, which holds each file's contents for the Files API, a preview feature on self-hosted servers. This requirement concerns buckets on Docker Compose, while on Kubernetes the server's workload identity receives access to the bucket.